Three subsections carry the discussion of what a trial may risk and offer its human participants: one for known potential risks (2.3.1), one for known potential benefits (2.3.2), and one assessing the two together (2.3.3, Assessment of Potential Risks and Benefits). Nothing is written directly under their parent heading. That parent is Section 2.3, Risk/Benefit Assessment, of `FDA-Clinical-Protocol-Template.md`, the NIH/FDA protocol template used by the clinical-trial-protocol skill in the anthropics/healthcare repository.